# Decision guide: can you delete this EFS storage destination?

Customer-owned storage lets a workspace on Enterprise Frontier Safeguards (EFS, in beta) send its Sealed Safety Data to your own bucket. In the Claude Console, each bucket appears as a storage destination. An Amazon S3 bucket shows as **Draining** when no workspace uses it now but one did earlier. Deleting its storage destination ends Anthropic's use of that bucket. Work through four questions first, because a delete can't be reversed.

**Which platform are you on?**

- On Claude Platform on AWS, a storage destination that any workspace has used can't be deleted.
- On Claude Platform, an Amazon S3 destination can be deleted only if Anthropic's records show that your organization uses Claude for internal tools alone.

**What if the delete isn't open to you?** Leave Anthropic's access in place, and speak with your Anthropic account team before you remove it.

**Does Anthropic still have access?** It must, until the delete has finished, because Anthropic looks inside the bucket before it removes the destination. The order on Claude Platform is to finish the delete, then remove Anthropic's access, and after that delete the bucket if you want to.

**Are you expecting the delete to erase data?** It removes nothing from the bucket. Transcripts, Safety Cases and your team's responses can all remain, and anyone who has access to the bucket and its key can read them. If the bucket will ever serve as customer-owned storage again, empty it beforehand, and include the earlier file versions when you do.